Dmitri, a backend engineer, lives in his terminal and editor. He tried an AI chat window for coding help, but he tired of pasting files into it, running the suggested commands himself, and losing his place each time he switched windows.

Claude Code fits the way he works. It is an agentic coding tool, meaning it acts on the work: it understands the codebase, executes commands and handles entire development workflows from natural-language instructions. It works in the terminal, the IDE, the browser, or even Slack.

Its strongest uses are software development, codebase navigation and git workflows. Because Dmitri would rather stay with his existing IDE and development tools than move to a separate interface, he can use Claude Code in his terminal alongside them and state in ordinary words what he wants done.